Claude Models on Google Cloud (Anthropic managed) has a timing rule for Enterprise Frontier Safeguards (EFS, in beta). If workspaces use customer-owned storage, meaning a bucket in your own cloud account that holds their Sealed Safety Data, carry out the steps to stop using that bucket before you cancel your subscription or delete your project. Cancellation does not take a workspace off the bucket, and project deletion does not either. The steps begin with taking every workspace off the bucket, and they must be followed in order to avoid losing data.